To find out whether a feature works on Anthropic's own Google Cloud offering, start with its status on the first-party Claude API, then check whether it is one of the listed exceptions. MCP tunnels are unsupported there, for example, while fast mode, user profiles and self-hosted sandboxes come with platform-specific conditions. This "first-party status plus exceptions" rule describes Claude Models on Google Cloud (Anthropic managed). Google's Vertex AI has separate availability and is the wrong baseline.